Someone new to video editing, and by his own description no expert, handled the edit of a model launch video from start to finish with Claude Code. That person was Anthropic's Thariq Shihipar, and the video was the one for the launch of Claude Fable. He recounts the project in "A field guide to Claude Fable 5: Finding your unknowns," dated July 6, 2026, under the heading "How this comes together: launching Fable."